**Q: Claude for Outlook drafted an email and I threw it away without sending. Did the draft still go to our telemetry collector?**

Yes, if tool inputs are being collected. The Claude for M365 add-ins record a tool input when the tool starts and send it when the tool's span ends. It reaches the custom OpenTelemetry collector even if you decline the change the tool asks to make or never send the draft. If the task pane closes while the tool is still running, the add-in tries to send the span on a best-effort basis, and that span and its log record have no `tool.success`. A collector delivered by an administrator-managed settings document gets tool inputs only when that content category is selected.